# Pre-launch checklist for MCP access in a Claude Managed Agents application

Run through these items before users depend on an agent that calls hosted MCP (Model Context Protocol) servers. Credentials for those servers live in a vault, a store managed for you by Anthropic, and the session names it at creation:

```json
{
  "agent": "agent_abc123",
  "environment_id": "env_abc123",
  "vault_ids": ["vlt_abc123"]
}
```

- [ ] **Each token comes from the right auth system.** Hosted servers such as `mcp.linear.app` and `mcp.notion.com` typically expect OAuth bearer tokens. A native REST API key is a different thing. Notion's `ntn_` integration token, for instance, is accepted by Notion's REST API and does not work for its MCP server.
- [ ] **No step reads a secret back from the vault.** The fields `access_token`, `refresh_token`, `client_secret`, `token` and `secret_value` are write-only, and API responses never include them. A check that fetches a credential to compare its secret with an expected value cannot work.
- [ ] **The smoke test goes beyond session creation.** The request above succeeds even when the vault's credential for a declared server is invalid.
- [ ] **The event handler surfaces `session.error`.** That event is where the MCP auth failure is described, so log it or show it to an operator.
- [ ] **Operators know when a retry happens.** After such a failure, the session attempts authentication again the next time it goes from `session.status_idle` to `session.status_running`.
- [ ] **The vault is chosen before the session starts.** `sessions.update()` can replace `agent.tools` and `agent.mcp_servers` on an `idle` session, but `vault_ids` is create-only.